"Revoke an unused certificate" is the procedure to follow, together with an Owner (Owner or Primary Owner), when nobody can account for a certificate authority (CA) listed on a Claude Enterprise MCP tunnel's page. It begins by ruling out an old CA that an install still serves. If that check leaves the CA unexplained, the organization also responds to a compromised MCP tunnel, even when the Owner has revoked the CA.